A developer fetches a token with the Azure CLI command `az account get-access-token` in the morning, tests Claude in Microsoft Foundry, and reuses that value in the afternoon. The afternoon request returns `401 Unauthorized`. Expiry is worth ruling out here, along with the token being invalid for another reason, because 1 hour is how long Microsoft Entra ID access tokens typically last.